# Memo: serving customers on AWS, Google Cloud and Microsoft from one Rust codebase

**To:** platform team
**Re:** cloud clients in the Anthropic Rust SDK (beta)

Three customers want our application to reach Claude through their own cloud. The SDK has a client for each cloud platform, and adopting one takes two steps. First, turn on the platform's Cargo feature, an optional part of the crate, with `cargo add anthropic --features <feature>`. Second, import the platform's module from `anthropic::platforms`.

**The AWS customer.** We have to ask which service they mean. Amazon Bedrock has two endpoints under one feature, `bedrock`: the `bedrock_mantle` module serves `bedrock-mantle`, and the `bedrock` module serves `bedrock-runtime`. Claude Platform on AWS is a separate choice, with `aws` as both its feature and its module.

**The Google Cloud customer.** The deciding question is who manages the models. Claude Models on Google Cloud (Google managed) uses the `vertex` feature and the `vertex` module. Claude Models on Google Cloud (Anthropic managed) uses the `google-cloud` feature and the `google_cloud` module.

**The Microsoft customer.** Microsoft Foundry uses `foundry` for the feature and for the module.

The Google Cloud customer has confirmed the Google managed option, so that work can start now:

```bash
cargo add anthropic --features vertex
```

```rust
use anthropic::platforms::vertex;

#[tokio::main]
async fn main() -> anthropic::Result<()> {
    let client = vertex::ClientBuilder::from_env()
        .region("global")
        .project("my-project")
        .build()?;
    Ok(())
}
```

The builder in this program is `vertex::ClientBuilder`, taken from the platform module, and it receives the region and the project.